# How to read Access Transparency events with a Compliance API key

Access Transparency logs views of your data by Anthropic personnel as `anthropic_access` events. These steps apply on Claude Platform and Claude Models on Google Cloud (Anthropic managed). Claude Platform on AWS works differently: there you sign every request with AWS credentials and use no Compliance API key.

1. **Set up the Compliance API.** The events can be read only while it is on.
2. **Create a key.** Either a Compliance Access Key or an Admin API key works, as long as it can read the Activity Feed, the Compliance API feed that carries these events.
3. **Read the feed** and look for `anthropic_access` events.
4. **Interpret what comes back.** If an event is present, someone at Anthropic viewed your data, and the reason codes tell you why. If none is present, the feed shows no access by Anthropic personnel, but only for the data that Access Transparency covers. Allow for delay as well, since an event can arrive up to 2 business days after the access it describes.
5. **Verify the events if you need to.** The transparency log lets you check the Access Transparency events themselves.

Turning the Compliance API off later doesn't stop Access Transparency. Anthropic goes on recording those events, and they become readable when you turn the API back on. Your organization's other activity is treated differently: it goes unrecorded during that period and can't be recovered afterward.